Kwame, a freelance graphic designer, has a mockup of an event invitation that his client has already signed off word for word. It now has to become code that works in inboxes, and the wording must not change.

For this job the Email Design & Copy - Automations.app plugin for Claude offers `edit-email-html`. The skill does two things: it revises an existing HTML email, or it converts user-owned design, copy or a mockup into inbox-safe HTML. Kwame's mockup is his own work, so it falls under the second use. While revising or converting, the skill preserves approved copy, brand elements and campaign requirements, which keeps the client's signed-off text and look in place. If the client later asks for a change to the finished HTML, the same skill handles that revision.